An identity administrator has rolled out company-provisioned credentials for connectors and wants to see how many employees now use them compared with those who still sign in on their own. For a Claude Enterprise organization, Get Connector Usage (`GET /v1/organizations/analytics/connectors`) in the Claude API reports both groups per connector, using an API key with the `read:analytics` scope.

The field `managed_auth_distinct_user_count` counts distinct users whose connector use ran on Enterprise Managed Auth, meaning an organization-managed credential provisioned through the organization's identity provider. The value is read from the token record each request used. Its companion, `individual_auth_distinct_user_count`, counts distinct users who used their own individual credential, connected through their own consent flow. The companion follows the same measurement, attribution and null rules, so both can be null, for example when managed-auth reporting is not enabled for the organization or the day predates 2026-07-01.